**`CapabilityNotSupported` and MCP elicitation**

`CapabilityNotSupported` is the error that the MCP SDK throws when a server attempts elicitation and the client doesn't advertise it, according to the elicitation reference of Anthropic's `build-mcp-server` skill. Elicitation is the feature that lets a server pause a tool call and ask the user for structured input through a native form. The reference states that no graceful degradation is built in, so a server must check for the capability and must have a fallback ready.